**Q: I figured team setup in Jetpost would be outside the plugin's reach, with no tools for creating a workspace or inviting people. Is that so?**

The tool list says otherwise. Jetpost's listing in the Claude marketplace includes nine tools whose names refer to workspaces, members, invitations or profiles:

```
create_workspace
get_workspace
invite_to_workspace
join_workspace
leave_workspace
list_members
get_invite_link
cancel_invitations
get_profile
```

Both cases that you raised have a matching name: `create_workspace` and `invite_to_workspace`. The listing presents workspaces together with permissions, as the feature for organizing notes by team and controlling who can view, comment or edit.